**How to build up prompt engineering skills for Claude with the 2024 resources**

The evaluation set of the Claude Cookbook guide "Retrieval augmented generation" (July 2, 2024) records two tutorials, one tool and one technique for people learning to write prompts for Claude. The steps below arrange them into a sequence and reflect what existed at that date.

**Step 1: Choose a tutorial.** Two prompt engineering tutorials were named. The GitHub tutorial covered prompt engineering concepts with examples. The Google Sheets tutorial was a lighter-weight version. Someone who wants the concepts laid out with examples would take the GitHub one, and someone who wants a lighter pass would take Google Sheets.

**Step 2: Try the prompt generator.** A prompt generator tool was released on May 10, 2024, and it was available through the Developer Console.

**Step 3: Add examples when the task is complex.** Including examples in a prompt improves Claude's performance on complex tasks in three ways:

- Examples reduce misinterpretation of the instructions.
- They keep structure and format consistent from one response to the next.
- They lead to more accurate outputs.

Suppose a prompt asks Claude to turn product reviews into short summaries with a fixed layout, and the layout drifts between responses. Adding a few sample reviews, each paired with a finished summary, targets the consistency benefit directly. If the summaries instead concentrate on the wrong details, the same samples show what was meant, which targets misinterpretation.